Forcing Claude Fable 5.2 or Claude Mythos 5.2 to call a tool isn't possible through the Messages API. Both forcing forms, `{type: "any"}` and the named-tool form `{type: "tool", name: "..."}`, are answered with a 400 error, a restriction that Claude Fable 5.1 already had. What remains available is `{type: "none"}` and the default, `{type: "auto"}`. These four shapes are values of the tool choice setting.